**Q: My Claude Agent SDK call crashed before any usable result came back. Can I rebuild the full cost from the assistant messages I logged?**

Only partly. Sum the `usage` on the assistant messages, counting each API response once; parallel tool calls share a message ID, so deduplicate on it (`message.message.id` in TypeScript, `message.message_id` in Python). In single-shot mode, sum all of them. In streaming input mode, sum only those that arrived after the last result.

That gives you the main loop's input and cache tokens. Subagent usage can't be recovered this way, and neither can output tokens or USD cost, because per-step `output_tokens` is a placeholder recorded before the response was generated. Use this method when no result arrived, or when the last one covered only a `/clear`.